Three times in a row, a freelance iOS developer named Tomás selects Fable as the model Claude should consult in Claude Code, and each time the choice fails to save.

His account requires the usage-credits consent, and he hasn't accepted it yet. On such an account, picking Fable in the `/advisor` picker saves nothing to the `advisorModel` setting, and Claude Code tells the user to run `/model fable` first. The advisor is the model that answers when Claude calls the server-side advisor tool.

The order that works:

1. Run `/model fable` and accept the usage-credits consent.
2. Run `/advisor` and pick Fable.

Using Fable as the advisor also requires Fable access. The advisor itself is deprecated and turns off starting in January 2027.